**House rules for our shared Claude API wrapper**

Our services in several languages call the first-party Claude API at `https://api.anthropic.com`. Contributors to the wrapper follow four rules.

**Rule 1: use the SDK iterator for full session scans.** To walk every Claude Managed Agents session (the Sessions API is in beta), write `client.beta().sessions().list().autoPager()` in Java, `(await client.Beta.Sessions.List()).Paginate()` in C#, `for await (const session of client.beta.sessions.list())` in TypeScript, `client.beta.sessions.list.auto_paging_each` in Ruby and `$client->beta->sessions->list()->pagingEachItem()` in PHP. None of them moves backward.

**Rule 2: look up the cursor scheme before adding a raw list call.** Many endpoints accept `page` and return `next_page`. Message Batches, Models and several Admin API endpoints differ: they accept `after_id` and `before_id`, and they return `has_more`, `first_id` and `last_id`. The endpoint's reference page lists its exact fields.

**Rule 3: check the body size against the endpoint being called.**

| Endpoint | Ceiling |
| --- | --- |
| Sessions, Agents, Environments | 32 MB |
| Messages, Token Counting | 128 MB |
| Message Batches API | 256 MB |
| Files API | 500 MB |

A larger body earns a 413 status with the error `request_too_large`.

**Rule 4: keep the identifying response headers.** Record `request-id`, a globally unique value such as `req_018EeWyXxfu5pfWkrYcMdjWG`, and include it in any support message about that call. Record `anthropic-organization-id` as well, which names the organization that the credential belongs to, and `anthropic-workspace-id`, which names the workspace that the credential resolved to.